Diego founded a small events-ticketing company, and his weeks vanish into formatting specs while customer conversations keep slipping. He senses that his time is misplaced but has never put it in writing.

One prompt in Claude Academy's "AI Fluency for builders" course targets this. In the self-reflection part of the builder brief exercise, which produces a reusable context document for AI, the builder completes this sentence before opening any AI tool:

"If AI could handle ___, I could spend more time on ___, which is where the most important decisions get made."

Diego might write "spec formatting" in the first blank and "talking to event organizers" in the second. The lesson's reflection returns to the sentence and asks what it revealed about where his energy is going versus where it should be. He also shares the answer with AI when drafting his brief.